Halfway through planning, a bookstore chain's network team changes its mind. The outbound proxy was going to leave one component's traffic alone, and now it will decrypt everything. The developer who runs the stock-lookup server's MCP tunnel in Claude Enterprise asks what this does to the `tunnel-client` image.

That decision alone determines the answer. With the choice to inspect all connections, `tunnel-client` must trust the forward proxy's certificate authority (CA), so it gets rebuilt with that CA. This holds for an install with a setup token and for one that uses your own certificates without a token. With the tunnel client exempt from inspection, the image needs no CA and shouldn't be rebuilt.

The restraint matters because trusting the CA lets the forward proxy read tokens, including the connect token. Choose full inspection only when you trust the forward proxy with both the setup token and the connect token.